# How to summarize newly created Claude Code agent proxy credentials

An agent proxy credential holds a secret that the Claude Code agent proxy injects into session requests to approved external services. These steps turn creation events from the Compliance API activity feed into one summary row each.

1. **Filter the feed.** Request only the creation type, and keep paging until `has_more` is `false`.

   ```
   GET /v1/compliance/activities?activity_types[]=ccr_agent_proxy_credential_created
   ```

2. **Copy the identity fields.** Each `CcrAgentProxyCredentialCreated` object has `credential_id` (like `apc_01HX...`), `display_name`, `profile_id` and `credential_type`, whose example values include `bearer`, `basic`, `github_app` and `mtls`.

3. **Record the allowed hosts.** The optional `host_constraint` array contains patterns like `api.example.com` or `*.example.com`, up to 100 of them. Store `host_constraint_truncated` beside it, since that boolean marks a list that omits some configured patterns.

4. **Add the Slack location when it is available.** It lives in `authorization_basis`, the optional object describing how the actor was authorized. `slack_channel_id` and `slack_team_id` give the channel and workspace that the credential's profile is bound to. `slack_enterprise_id` gives the Enterprise Grid organization and is empty for a workspace outside one. The whole object is absent for system-initiated operations and for credentials created via a provisioning link, so guard against that.

```python
def summarize(event):
    basis = event.get("authorization_basis") or {}
    return {
        "id": event["credential_id"],
        "kind": event["credential_type"],
        "name": event["display_name"],
        "profile": event["profile_id"],
        "hosts": event.get("host_constraint") or [],
        "hosts_capped": event["host_constraint_truncated"],
        "channel": basis.get("slack_channel_id"),
        "workspace": basis.get("slack_team_id"),
        "grid": basis.get("slack_enterprise_id"),
    }
```

The deleted, rotated and updated credential activities also have an optional `authorization_basis`; automatic system-initiated rotations omit it.